**Last week I mentioned to Claude Tag which repo our changes go to, and it doesn't seem to have kept that. I thought it remembered everything said to it?**

Claude Tag decides what to save, so it may not keep something you said in passing. To make an instruction permanent in a Slack channel's memory, say so explicitly:

```text
@Claude remember for this channel: changes go to acme/data-pipeline, never acme/website, and run the lint check before opening any pull request.
```

Anyone in the channel can save an instruction this way. Keep it short, as in the example, because long entries crowd out everything else in memory. To confirm that it was saved, ask `@Claude what do you remember about this channel?` and check the list.